To recover from failures, a fleet-maintenance app nudges its agent and expects half-finished parts orders to pick up where they left off. After one nudge, every order in progress came back with an error.

The app uses Claude Managed Agents (beta, header `managed-agents-2026-04-01`) with async tools, where scripts make the tool calls. An `exhausted` error from outside a model request (a `session.error` whose `retry_status` has the type `exhausted`) had come as the server resumed work on a `running` thread. The same outcome follows when it comes after the last waiting call is answered. The thread idled with `retries_exhausted`, scripts still open.

When such a thread next runs, the server ends all its open scripts, even those waiting on the developer. Their open calls close with `is_error` set to `true`, and answers to closed calls have no effect. The recovery message should ask the agent to redo the unfinished orders.